**Q: What commands does cwc-makers give me, and which one do I run first?**

Run `/maker-setup` first, since it is the intended entry point. The cwc-makers plugin for Claude Code, which onboards the Code-with-Claude Makers Cardputer kit, has three components, and a user can invoke each of them.

`/maker-setup` is a slash command defined in `commands/maker-setup.md`. It clones the `moremas/build-with-claude` repository and runs the full onboarding. The other two are skills: `/m5-onboard`, in `skills/m5-onboard/`, and `/cardputer-buddy`, in `skills/cardputer-buddy/`. You can type either skill's name yourself, and Claude also triggers the skills automatically when they are relevant.